Where should a task list be stored, and what happens if there isn't one yet? In Anthropic's productivity plugin, from the anthropics/knowledge-work-plugins repository, the answer is always the current working directory. Claude is instructed to work with an existing `TASKS.md` in that directory by reading and writing it, and to build a new one from a provided template when the file is missing. These instructions belong to the plugin's task-management skill.